**We deploy to several clouds, and I'm building one lookup table of model names. How many different strings does Claude Mythos 5.1 need?**

Three strings cover all six platforms, because only the two Amazon Bedrock entries differ from the plain ID:

| Platform | Model ID |
| :---- | :---- |
| Claude API | `claude-mythos-5-1` |
| Microsoft Foundry | `claude-mythos-5-1` |
| Claude Models on Google Cloud (Google managed) | `claude-mythos-5-1` |
| Claude Models on Google Cloud (Anthropic managed) | `claude-mythos-5-1` |
| Amazon Bedrock | `anthropic.claude-mythos-5-1` |
| Amazon Bedrock (bedrock-runtime) | `global.anthropic.claude-mythos-5-1` |

Amazon Bedrock adds the `anthropic.` prefix, and bedrock-runtime uses `global.anthropic.` instead, so keep those as separate rows. Claude Mythos 5.1 is available only to organizations verified through Anthropic's verification programs.